**Q: Got `storage_profile_mismatch` while updating a Workspace in the Claude API. What's mismatched, exactly?**

The Workspace's storage and its user profile don't agree. Update Workspace (`POST /v1/organizations/workspaces/{workspace_id}`) returns this value in `error.details.error_code` with HTTP status 400.

Only two arrangements are accepted. Either the Workspace and its storage have the same user profile, or both have none. A profile on one side only, or two different profiles, violates the rule. On the Workspace side, a user profile is attached through the `user_profile_id` body parameter, so compare that ID with the profile on the storage. Keep in mind that a Workspace's `user_profile_id` can't be replaced or removed once set.